**Allowed websites** is the setting in Claude Tag's **Connect GitLab** form where an admin names a self-managed GitLab instance. It is on the form's **Advanced** tab: open that tab and add the instance's hostname. The form sets up the GitLab connector, which gives Claude GitLab API access with a personal access token. Adding the hostname works only for an instance reachable from the public internet; in an Anthropic-hosted environment, a private-network instance without a public address can't be connected.